**Q: Zoom Scribe returns 401. What does auth need?**

According to the Scribe runbook in the partner-built Zoom plugin for Claude, a `401` or other auth failure points to one of two causes: the wrong credential pair or an expired JWT (JSON Web Token). Check both against the runbook's credential requirements. You need a Build-platform issuer credential pair available. The JWT must be generated with `HS256`, and its expiry must be one hour or less. The runbook also requires that the secret stay server-side. If you confirm that the pair is the Build-platform issuer pair, the token's expiry is the remaining cause that the decision tree names.